Before leading a weekend outing, a scout troop volunteer wants to know where trail suggestions in Claude would come from. He wonders how many routes stand behind them and whether people who have walked them left any feedback.

The AllTrails listing in the Claude marketplace speaks to both points. It describes AllTrails as "the world's most popular and trusted outdoor exploration platform," which is the listing's own claim. It puts the collection at more than 500,000 curated trails and says they come complete with reviews, photos and ratings. That feedback, according to the listing, comes from a community of over 90 million trail-goers. For the volunteer, these figures describe the platform behind the AllTrails plugin, which lets him look for a hike with AllTrails directly in Claude.